A project coordinator at a construction firm, Hana, has a new laptop and no longer has the access details that let her use Claude in Excel through the company's gateway. She starts writing to Anthropic to ask for a replacement.

The request should go to her own IT team. When Claude's Office add-ins (Claude for M365) run on a third-party connection path (LLM gateway, Bedrock direct, Vertex AI direct or Foundry direct), the organization's IT team manages that path's resources, and Anthropic cannot provide or reset credentials. Every one of these paths also has two shared prerequisites. Claude for Excel, PowerPoint, Word or Outlook must be installed from Microsoft AppSource or via admin deployment, and the organization needs Microsoft 365 with Entra ID for admin consent and token issuance.